**I have a Go function that runs my test suite, and I want the Claude Managed Agents session tool runner to call it. What type does the runner expect, and can I pick any name?**

The session tool runner, the Go SDK's beta helper that executes custom tool calls for a session, takes `anthropic.BetaTool` values in the `Tools` field of `anthropic.SessionToolRunnerOptions`. Build each one with `toolrunner.NewBetaToolFromJSONSchema`. The name is not a free choice: each tool must be named as it is on the agent.

```go
opts := anthropic.SessionToolRunnerOptions{
    Tools: []anthropic.BetaTool{runTests},
}
```

In this snippet, `runTests` is the Go variable holding the tool. The requirement applies to the tool's own name, which has to match the custom tool defined on the agent.